**Q: Is the 92% saving from running data files through code execution something I should expect on my Claude app? We already cache prompts.**

Mind the test condition: that 92% was measured with prompt caching off, so it doesn't tell you the saving for an app that already caches. Measure your own before quoting a number. The test was a data task of 25 questions, in which Claude processed the data files through code execution. Cost was only one of the results. Accuracy rose from 7 correct answers to 25 of 25, and the task ran faster, which makes this a lever on the Claude Platform that improved quality while lowering spend in Anthropic's test.